Acquiring new skills and finishing analysis tasks "far more quickly" were the two benefits that one customer said Claude was bringing to their academic research group. The same person reported that "I figured out how to do [insert X] with Claude" had turned into a frequent refrain in discussions with their team. The testimonial is the customer's own account, and it appears on Anthropic's page for the Claude Team plan for scientists.